A computer science student building his first Claude Code plugin has the prompt text ready but doesn't know where to save it or how to attach a description and tool permissions.

The examples in the command-development skill of Anthropic's plugin-dev plugin all follow one layout. Every slash command is a Markdown file inside the plugin's `commands/` directory, for instance `commands/analyze.md`. Settings go at the top in YAML frontmatter, a block between two `---` lines, and the prompt follows underneath. The fields that appear in the examples include `description`, `argument-hint`, `allowed-tools` and `model`.

The audit example, `commands/full-audit.md`, shows all four:

```markdown
---
description: Complete code audit using plugin suite
argument-hint: [directory]
allowed-tools: Bash(*)
model: sonnet
---

Running complete audit on $1:
```

Not every example uses every field. `commands/gen-api-docs.md` sets only `description` and `argument-hint`.